Three is the maximum number of follow-up offers an owner hears after a stock review, and none of them may be something already turned down that session. The most relevant comes first, with its exact trigger phrase: an owner who wants POs drafted and sent end to end is pointed to "reorder" (`/restock`). At most two others can be added, for example "pay the bills" (`/pay-the-bills`) or "cash forecast" (`cash-flow-snapshot`). Before any offer, a single line sums up the total buy and the items near stockout. This is how inventory-planner, in Anthropic's small-business plugin, ends a run.